`NobodyHardDeletesSlabVersions` is a bucket policy statement on a customer-owned Amazon S3 bucket for Enterprise Frontier Safeguards (EFS, in beta). It denies `s3:DeleteObjectVersion` under `slab/` to every person and role, including Anthropic's. While the policy keeps this statement and versioning is on, only the lifecycle rules can permanently delete an object version under `slab/`. Anthropic's roles can't change the bucket policy, versioning or the lifecycle rules.